Your gateway team has handed you one long-lived key, and a self-hosted Claude Managed Agents server running with `inference.provider: gateway` must present it on model calls. Store the key in an environment variable of the server, for example `TEAM_GATEWAY_TOKEN`, since credentials never go in the settings file. Then tell the server two things: the supplier is `env`, and the variable to read is `TEAM_GATEWAY_TOKEN`. Those are `inference.credentials.supplier: env` and `inference.credentials.env.var` (`CMA_INFERENCE__CREDENTIALS__ENV__VAR`), which the `env` supplier requires. A mistake to avoid is pasting the key into `env.var`, which expects only a variable name.